# Postmortem: two false starts with an HTTPS route on an MCP tunnel

A team using MCP tunnels on Claude Platform (research preview) tried to expose an internal ticketing MCP server through the tunnel proxy, the component that forwards tunnel traffic to upstream MCP servers. The team ran Compose, so every edit went into `/etc/mcp-gateway/config.yaml`. On Helm, the same fields would have come from `gateway.config.*` and been rendered into a ConfigMap.

**First attempt.** The engineer pasted the server's full URL:

```yaml
routes:
  tickets: https://10.20.0.15:8443/mcp
```

The proxy refused this while loading its configuration, with `invalid upstream (must be scheme://host:port)`. The trailing `/mcp` was the cause. An upstream value consists of a scheme, a host and a port, with nothing after them, and the port can never be dropped.

**Second attempt.** With the path removed, one gap remained. The upstream used `https://`, yet `upstream.tls.ca_file` had no value (it has none by default) and `upstream.tls.include_system_cas` was still `false`. In that state the proxy has no trust anchor for the certificate that the upstream presents. Either field, or both together, closes the gap.

**Final configuration fragment:**

```yaml
log_level: debug
routes:
  tickets: https://10.20.0.15:8443
upstream:
  tls:
    ca_file: /etc/mcp-gateway/internal-ca.pem
```

**Follow-ups.** The engineer had changed `log_level` to `debug` while investigating, and afterwards deleted the line to return to the default, `info`. The remaining choices are `warn` and `error`. The team left `shutdown_timeout` unset, so a graceful shutdown waits `30s` for in-flight requests.